**Hitting the token limit, or paying for tokens that no longer help**

An agent on Claude Platform that runs for a long time eventually faces one of two outcomes: it reaches the token limit, or its context fills with material that still costs money without being useful anymore. Both come from the same cause. Every tool result, every stretch of the model's reasoning and every user message adds to what the context window holds. This accumulation of context is why managing context is a common challenge in long-horizon agent design.